Who issued the JWT, which back end it represents, whom it is for, when it was created, and when it expires: a Claude Platform OAuth (beta) client assertion has to state all five. The issuer must be the identity provider's URL precisely as it was registered through Workload Identity Federation. The back end's subject must satisfy the app's subject pattern, if the settings include one. Expiry cannot exceed issue time plus the issuer's maximum lifetime, which defaults to 1 hour. In order, the claims are `iss`, `sub`, `aud`, `iat` and `exp`.